**Why a Claude Code skill's relative path stops working mid-session**

An injected shell command in a Claude Code skill can find a file early in a session and miss it later. Such commands, written as `` !`<command>` ``, execute from whatever directory the session shell is in at that moment, and a `cd` run by Claude changes it. Relative paths shift along with it. A path that has to resolve consistently should be built from a variable:

```markdown
!`cat ${CLAUDE_PROJECT_DIR}/package.json`
```

The two to use for this are `${CLAUDE_PROJECT_DIR}` and `${CLAUDE_SKILL_DIR}`.